A regional sales manager sees that her reps carry dozens of open opportunities and cannot easily tell which have gone quiet and which still deserve a call. She looks for a company that has tackled this with its existing records. IDC, the technology intelligence firm, is an example. According to Anthropic's October 28, 2026 article, IDC's sales team ran a tool built with Claude that reads an export from the company's CRM, the customer relationship management system where deals are tracked. In minutes, the tool tells each rep two things: which of their deals have stalled and which are worth chasing. The input is the exported CRM data, and the output is specific to each rep's own deals.